**Why `gateway.yaml` has no switch for proxy-only egress**

Nothing in a Claude apps gateway's `gateway.yaml` can loosen the check that the gateway makes on destination addresses by enabling proxy-only egress, the mode that forwards unresolved hostnames to a proxy. The mode, available on v2.1.277 or later, is enabled from the gateway's environment instead. It is safe only if the proxy restricts destinations at least as tightly as the gateway does. With a proxy URL set, both no-proxy variables empty, and `CLAUDE_GATEWAY_ALLOW_LOOPBACK` off, add `CLAUDE_GATEWAY_PROXY_IS_EGRESS_BOUNDARY=1`:

```bash
export HTTPS_PROXY=http://proxy.corp.example.com:3128
export NO_PROXY=
export no_proxy=
export CLAUDE_GATEWAY_PROXY_IS_EGRESS_BOUNDARY=1
```